Someone beginning unfamiliar work may not know what questions to ask, what good looks like, what historical work has been done, or what potholes to avoid. A feature in a new area of the codebase is one such case, and iterating on a design is another. The author of "A field guide to Claude Fable 5" (July 6, 2026) suggests having Claude identify and explain these unconsidered matters, usually with context about the user's background and knowledge. The author calls them "unknown unknowns," names the request a "blind spot pass," and puts both phrases in the prompt word for word.